A developer at a podcast network is creating an agent that cleans up episode transcripts. She has two blanket rules in mind: tools should be available unless she says otherwise, and they should all follow one approach to approvals. She wonders whether each rule needs its own block.

One object holds both. In Claude Managed Agents (beta, header `anthropic-beta: managed-agents-2026-04-01`), the built-in tools come from an `agent_toolset_20260401` entry in the agent's `tools` array. That entry's `default_config`, the toolset's default settings, accepts `enabled` and `permission_policy` side by side:

```json
{
  "type": "agent_toolset_20260401",
  "default_config": { "enabled": true, "permission_policy": { "type": "auto" } },
  "configs": [
    { "name": "web_fetch", "enabled": false },
    { "name": "web_search", "enabled": false }
  ]
}
```

`"enabled": true` covers her first rule by leaving tools on by default. The `auto` permission policy covers the second: under it, a tool call can pause for her approval. The entry goes in the body of `POST https://api.anthropic.com/v1/agents`.